The owner of a tabletop-game shop uses an agent that cross-checks rulebooks, and its developer wants a single sentence that gets a quick "here's where I am" without inviting the agent to wrap up.

Anthropic's Python example for quiet agents on the Claude API supplies this text:

```python
REMINDER = (
    "The user hasn't heard from you in a while: "
    "say in a few words what you're doing, then continue."
)
```

The sentence does two jobs. "In a few words" asks for a brief status, and "then continue" tells Claude to go on working. Send it after the tool results, once several steps have shown the user nothing, as a turn-scoped system message, meaning an instruction that lasts until the next user message: `{"role": "system", "content": REMINDER, "clear_at": "next_user_message"}`. That message type is in beta under `mid-conversation-system-clear-at-2026-08-21`. Stop after two or three if the turn stays quiet.